**When the default effort is not enough**

An agent working on a very hard coding job may need more than Claude Sonnet 5 provides at its default effort of `high`. The recommended step for the hardest coding and agentic work is to raise the effort parameter, which tunes intelligence against token spend, to `xhigh`. If the goal is the most capability the model can offer, with token spending left unconstrained, the level to select is `max`.